**Briefing: new data for Claude Code hooks, telemetry, status lines and skills**

*Scope: Claude Code 2.1.118, 2.1.119 and 2.1.120.*

**Hooks can call MCP tools.** From 2.1.118, a hook can invoke an MCP tool directly. The hook type for this is `type: "mcp_tool"`.

**Hooks receive timing.** Version 2.1.119 put a `duration_ms` field into the inputs of `PostToolUse` and `PostToolUseFailure` hooks. The value is the tool's execution time. Time spent in permission prompts and in PreToolUse hooks is left out of it.

**OpenTelemetry events carry more attributes.** Also in 2.1.119, both the `tool_result` and `tool_decision` events gained `tool_use_id`. One further attribute, `tool_input_size_bytes`, was added to `tool_result`.

**The effort level is exposed in two places.** The status line receives JSON on stdin, and since 2.1.119 that JSON includes `effort.level` and `thinking.enabled`. One release later, 2.1.120 let skills reference the current effort level by writing `${CLAUDE_EFFORT}` in their content, for example:

```
The current effort level is ${CLAUDE_EFFORT}.
```

**Which name goes where**

| Consumer | Name | Since |
|---|---|---|
| Hook definition | `type: "mcp_tool"` | 2.1.118 |
| `PostToolUse`, `PostToolUseFailure` input | `duration_ms` | 2.1.119 |
| `tool_result`, `tool_decision` events | `tool_use_id` | 2.1.119 |
| `tool_result` event | `tool_input_size_bytes` | 2.1.119 |
| Status line stdin JSON | `effort.level`, `thinking.enabled` | 2.1.119 |
| Skill content | `${CLAUDE_EFFORT}` | 2.1.120 |